`--debug` is the Claude Code flag that lets you see the debug log, where several reasons for a skipped subagent file are recorded. Claude Code skips the file and logs the problem when the `name` starts with `-`, contains `:`, or exceeds 256 characters; when there is a `name` but no `description`; or when the YAML doesn't parse, in which case no fields are read. Plugin subagents differ: one whose frontmatter has no `name` or doesn't parse can still load, under its filename.

```bash
claude --debug
```